Ephemeral environments add a step to each round of `/claude-api hillclimb`, the loop that improves a Claude-powered app against an eval. A CI runner and a remote session are two examples of a machine or session that does not last. In such a setting, the round's `vN/` directory, which holds that round's results, summary and transcripts, is written as usual and also copied to storage that survives the session or machine.